`mcp_toolset` is an entry type in the `tools` array of a Claude Managed Agents agent (beta, `managed-agents-2026-04-01`). It refers to an MCP server declared in `mcp_servers`, and its `mcp_server_name` matches that server's `name`. The entry can share the array with `agent_toolset_20260401`, as in this part of a `POST /v1/agents` body:

```json
"mcp_servers": [
  { "type": "url", "name": "my-tools", "url": "https://my-mcp-server.example.com/sse" }
],
"tools": [
  {
    "type": "agent_toolset_20260401",
    "default_config": { "permission_policy": { "type": "auto" } },
    "configs": [
      { "name": "web_fetch", "enabled": false },
      { "name": "web_search", "enabled": false }
    ]
  },
  { "type": "mcp_toolset", "mcp_server_name": "my-tools" }
]
```